**We route cheap jobs to Claude Haiku 4.5 and some legacy jobs to Claude Opus 4.5. Can one shared config put everything on adaptive thinking?**

Not for those two models. Adaptive thinking, the Claude API mode set with `thinking.type` `"adaptive"`, isn't available on Claude Haiku 4.5 or Claude Opus 4.5. Extended thinking is the only thinking mode they have, which means `thinking.type` `"enabled"` together with `budget_tokens`.

Leave the budget in requests to those models, and apply the adaptive settings only to models that offer adaptive thinking, such as Claude Opus 4.6 and Claude Sonnet 4.6. The budget can go once a job moves to such a model. Note that Claude Opus 4.5 is itself deprecated, so your legacy jobs will need a replacement model before its retirement date.